Why is the agent ignoring me? A farm manager typed "skip the north field" into an irrigation-scheduling app while the agent was paused for a valve confirmation. The schedule never changed, and the developer is about to add automatic resending.

The app is built on Claude Managed Agents (beta, header `managed-agents-2026-04-01`) with async tools, where scripts make the agent's tool calls. Its events show a `session.error` with a `retry_status` of type `exhausted`, from outside a model request, just as the thread started running again from `requires_action`. The valve call was still waiting.

In this case the message or answer that was sent stays unread until the thread gets its next input. The thread idles at `requires_action` again with its scripts open, so waiting alone changes nothing. The app should show the note as pending and prompt for the next input, such as the valve confirmation.